"Don't look anything up online," reads the last line of the prompt for a brewery's batch-log analyzer. The logs hold everything the job requires, and the developer would prefer a setting to a sentence in the instructions.

Claude Managed Agents offers one in its built-in toolset, `agent_toolset_20260401`. The toolset entry has two parts. `default_config` holds the default permission policy for the toolset, and `configs` turns individual tools on or off by `name`. In the Ruby SDK:

```ruby
agent = client.beta.agents.create(
  name: "Batch Log Analyzer",
  model: :"claude-opus-5-6",
  tools: [
    {
      type: "agent_toolset_20260401",
      default_config: {permission_policy: {type: "auto"}},
      configs: [
        {name: "web_fetch", enabled: false},
        {name: "web_search", enabled: false}
      ]
    }
  ]
)
```

Both web tools are now disabled. Setting `enabled` to true on `web_fetch` or `web_search` is right only when the job as described needs the web. Under the `auto` policy, a tool call with no determination pauses with `evaluated_permission == :ask` and waits for the application's decision.